# Troubleshooting: 409 when deleting a project with the Compliance API

**Symptom.** You try to remove a Claude project with Anthropic's Compliance API and receive status 409. The request looks like this, with the compliance API key passed as a Bearer token in the `Authorization` header:

```bash
curl https://api.anthropic.com/v1/compliance/apps/projects/$PROJECT_ID \
    -X DELETE \
    -H 'anthropic-version: 2026-10-21' \
    -H "Authorization: Bearer $ANTHROPIC_COMPLIANCE_API_KEY"
```

**Cause.** The endpoint being called is Delete project, `DELETE /v1/compliance/apps/projects/{project_id}`, which exists to delete a project for compliance purposes. It comes with one stated condition: no chats may be attached to the project. If chats exist, 409 is the status it returns.

**What to do.** Check whether the project still has chats attached. Sending the same command again while they remain meets the same condition and draws the same status. Once the project has no attached chats, it satisfies the requirement and you can repeat the request.

**Before you retry.** A request that passes is a hard delete of the project and its associated data, so confirm that `$PROJECT_ID` holds the project you intend to remove.

**How to tell that it worked.** A successful response includes the string field `claude_project_id`, which holds the ID of the Claude project that was deleted. Compare that value with the ID you sent in the path to confirm which project was removed.